**I've always understood that public clients get a reduced set of scopes. Does that apply to signing in with Claude, and are billing scopes in the same list?**

It doesn't apply here. Both client types can request every sign-in scope. The discovery document for signing in with Claude (beta) names four of them in its `scopes_supported` field:

- `openid`
- `email`
- `profile`
- `offline_access`

Conditions attach to the scopes, whatever your client type. `email` and `profile` need `openid`, and `offline_access` requires turning on **Offline access** on the app's **Permissions** tab first.

Billing scopes are not in this list. Linked billing has its own separate billing scopes, so don't treat these four values as the ones for a Linked billing request.